**Settlement-communication posture in the `demand-draft` gate**

Item 4 of the pre-draft checklist in the `demand-draft` skill is settlement-communication posture. The skill, in Anthropic's litigation-legal plugin (claude-for-legal repository), calls for researching the protections that apply in the forum: FRE 408 in federal court, the state equivalent otherwise. It notes that "protection attaches from conduct and context, not merely from labeling the communication." The item reports what the intake says (protected, not protected or case-by-case), states whether markers will be included or omitted, and commits to a draft whose substance supports the posture.